**Q: Does the code review in Matt Pocock's Skills also look at whether the code matches the spec? I assumed so but want to confirm.**

It does. The `/code-review` skill in the Matt Pocock's Skills plugin, which is listed in the Claude marketplace, performs what the listing calls a dual-axis review. One axis is standards, and the other is spec compliance. A review therefore covers both whether the code meets standards and whether it complies with the spec. The same plugin includes `/to-spec`, which turns a conversation into a formal spec, and `/implement`, which builds from specs with test-driven development.